A logistics company runs route-planning agents from services written in several languages. Each service needs a way to lift the spending cap on a paused job, and the Python team's snippet doesn't translate directly to Go or PHP.

In Claude Managed Agents (beta), a session's budget is removed with an update that passes `"budget": null`. Each SDK spells that null differently:

| SDK | Syntax |
| --- | --- |
| Python | `budget=None` |
| TypeScript | `budget: null` |
| Ruby | `budget: nil` |
| Go | `Budget: param.NullStruct[anthropic.BetaManagedAgentsBudgetLimitParam]()` |
| Java | `.budget(Optional.empty())` |
| C# | `Budget = null` |
| PHP | `requestOptions: ['extraBodyParams' => ['budget' => null]]` |
| CLI | `--budget null` |
| Rust | `.budget(Nullable::Null)` |

PHP sends the null through extra body parameters in the request options. Whichever language is used, removal automatically resumes work that paused at the cap, and the budget can't be added back to that session afterward.